AIScientist.Tools is the interactive web platform of ToolUniverse, the scientific tool ecosystem that Claude can use through a desktop extension in the Claude Desktop App. It is a live tool discovery and execution interface for exploring 700+ scientific tools. Alongside it, the ToolUniverse Documentation covers installation, usage and advanced features, including a quick start tutorial for 5-minute setup. The Slack Community offers peer support and collaboration, and GitHub Issues is the place for reporting bugs and requesting features.